# How to tighten the Claude Code HIPAA settings example

The file `examples/settings/settings-hipaa.json` in the anthropics/claude-code repository is a sample that an organization deploys as `managed-settings.json`. It favors a working developer setup over the tightest possible one, and its README offers three optional changes. The organization remains responsible for deciding what its environment needs.

**1. Shorten retention.** `cleanupPeriodDays` sets the retention period for local session data, which is 30 days as shipped. Set it lower, for example `7`.

**2. Cut off the network.** Empty `sandbox.network.allowedDomains`, the list of hosts that sandboxed commands can reach. They then reach no host at all, so `git` against your Git host and package installs fail inside the sandbox.

Steps 1 and 2 produce these values:

```json
{
  "cleanupPeriodDays": 7,
  "sandbox": {
    "network": {
      "allowedDomains": []
    }
  }
}
```

**3. Protect home-directory files.** Some files later run or configure tools outside the sandbox. Add them to `sandbox.filesystem.denyWrite`, and give each a matching `Edit` rule in `permissions.deny`, because `denyWrite` binds sandboxed commands and not Claude's own file edits. The README's examples are `~/.bashrc`, `~/.profile`, `~/.zshrc`, `~/.gitconfig`, `~/.config/autostart`, `~/Library/LaunchAgents`, `~/.yarnrc`, `~/.yarnrc.yml` and `~/.bunfig.toml`.

**Before deploying step 3 on Linux or WSL2,** create every listed path. When a listed path doesn't exist, the sandbox stands in for it with an unreadable placeholder, so a missing `~/.yarnrc.yml` on the list stops every `yarn` command. Shell files also need real content, since an empty `~/.bash_profile` or `~/.xinitrc` can break a login.